Sometimes a Go program has to give its Claude API client one particular key instead of relying on environment credentials such as `ANTHROPIC_API_KEY`. Only in that case does the Anthropic Go SDK call for an explicit key. The key string is wrapped in `option.WithAPIKey`, from the SDK's `option` package, and passed to the constructor:

```go
client := anthropic.NewClient(option.WithAPIKey("your-api-key"))
```